No client configuration gets a Claude Code request for Claude Fable 5, Fable 5.1 or Fable 5.2 accepted when a Zero Data Retention (ZDR) organization isn't permitted to use those models, because the rejection happens on the server. Developers in that situation see the restriction in one of two ways: the Fable models are missing from the `/model` picker, or they are listed there as disabled.